An app can obtain another ID token for someone who signed in earlier, without routing that person through Claude a second time. Sign in with Claude (a beta service, so behavior can change) calls this operation a refresh, and the credential that the app uses for it is a refresh token. Control over the arrangement is shared, since the developer and the user can each end what the token belongs to. That thing is named a sign-in connection.